One function called `reply_to_tool` handles every tool-related prompt in a theater box office assistant, and the developer can no longer say which event it ought to send in which case.

Claude Managed Agents (beta) has three user events for responding to tool calls, and each answers a different question:

- **May this call run?** Send `user.tool_confirmation` to approve or deny an agent, MCP, or custom tool call when a permission policy requires confirmation.
- **What did my own tool return?** Send `user.custom_tool_result` after an `agent.custom_tool_use` event, such as a seat lookup, provided that the call is allowed.
- **What did the agent toolset return?** Send `user.tool_result` to provide `agent_toolset` results. This applies only to sessions with `self_hosted` environments, and the SDK helpers and CLI do it automatically.

If the box office has no `self_hosted` environment, the function splits into just the first two cases.